**Something's off with my Slack integration in Claude Code. Who or what should I turn to for help with the Slack plugin?**

The Slack plugin's README in Anthropic's knowledge-work-plugins repository names two places to go with questions about the Slack MCP server or with integration issues. The first is the official Slack MCP server documentation at https://docs.slack.dev/ai/mcp-server/. The second is your Slack workspace administrator, who is also the person who must approve MCP integration before the plugin can be used.